**I'm new to Claude Code and a bit wary of hooks. Does it tell me anything when a folder comes with hooks, or when our company's hooks don't load?**

It does both as of version 2.1.329, which added two hook warnings. The first appears in the trust dialog, the prompt where you decide whether to trust a folder, and it says where that folder's hooks are declared.

The second concerns hooks defined in managed settings. If those hooks fail to load, a warning appears in the conversation itself. That warning was added for Claude Desktop and other non-interactive hosts.